A language-tutoring service keeps one running chat per student, and its Rust backend chops off the oldest messages by hand whenever the history gets long. The team wants the Claude API to manage the context instead.

Compaction, a beta feature, is the option to switch on. In the Rust SDK (`anthropic` crate, in beta) it is expressed as an edit inside the request's context management settings, together with the `compact-2026-01-12` beta header. The types come from the beta messages module, and the call goes to the beta client:

```rust
use anthropic::types::beta::messages::{
    BetaCompact20260112Edit, BetaContextManagementConfig, BetaMessageParam, MessageCreateParams,
};

let mut params = MessageCreateParams::new("claude-opus-5-6", [BetaMessageParam::user("Hello")], 16000)
    .add_beta("compact-2026-01-12")
    .context_management(BetaContextManagementConfig::new().add_edit(BetaCompact20260112Edit::new()));
let message = client.beta().messages().create(&params).await?;
params = params.add_message(message);
```

Here `client` is a `Client::from_env()` and `16000` is `max_tokens`. Passing `&params` leaves the parameters available, so the reply can be appended for the next lesson turn.